**Glossary: the seven fields of a Claude `search_result_location` citation**

A `search_result` block is the way an application hands its own text to Claude for citation, with a `source`, a `title` and a `content` array of text blocks. When `citations.enabled` is `true` (it is off by default), text in a Messages API response that draws on such a block carries citation objects. Each object has seven fields.

**`type`.** A fixed string, `"search_result_location"`, which marks the citation as pointing into a search result.

**`source`.** A string copied from the `search_result` block you sent. If you supplied `kb://article-1234`, that value comes back, so a link or label can be built from the citation alone.

**`title`.** Also copied from your block, but typed as string or null. Display code needs a fallback for the null case, which `source` never requires.

**`cited_text`.** The complete text of the cited block or blocks, concatenated. This string is not counted toward output tokens, however long the quoted passage is.

**`search_result_index`.** An integer, counted from 0, that says which `search_result` block in the request is meant.

**`start_block_index`.** The 0-based position of the first cited text block inside that result's `content` array. The block at this position is part of the citation.

**`end_block_index`.** The position where the range stops. The block at this position is left out.

The last two entries are read as a pair. They select blocks the way a Python slice selects list items, and `cited_text` holds `content[start_block_index:end_block_index]` joined together. A result with a single text block is therefore cited with a start of 0 and an end of 1.